Prompt caching in the Claude Messages API is sensitive to the extended thinking budget. When `budget_tokens` differs from one request to the next, cached messages miss. The rule that follows is to choose a single budget and send it unchanged for the whole conversation. Extended thinking is the deprecated mode, for earlier models such as Claude Opus 4.5, in which each request states how many tokens Claude should aim to think with.